**Q: I'm new to this plugin. What makes a gap in our AI policy serious enough that the policy monitor says we must fix it?**

The label for that is a REQUIRED update. The `policy-monitor` skill of the ai-governance-legal plugin (anthropics/claude-for-legal) assigns it in either of two situations. In the first, the AI policy makes a commitment that an output contradicts, an output being saved work such as an AI Impact Assessment, a triage result or a vendor AI review. In the second, an approved use case has no policy coverage and also affects external parties. The skill's stated reason is that not updating the policy in these cases creates a material misrepresentation. Its other, lower-urgency label is ADVISABLE.